To ask a user for text in an MCP (Model Context Protocol) form-mode `elicitation/create` request, a server adds a property with `type: "string"` to `requestedSchema`. It can then bound the length with `minLength` and `maxLength`, name a `format`, give a `default`, and add a `title` and `description`, though none of these extras is required:

```json
{"type": "string", "title": "Display Name", "description": "Description text", "minLength": 3, "maxLength": 50, "format": "email", "default": "user@example.com"}
```

The 2026-07-28 MCP specification names this property shape `StringSchema`.